**Q: What are "parent settings," and do laptops that only have Claude Desktop need anything special for our Claude apps gateway?**

Parent settings are the settings an app, such as Claude Desktop, passes to Claude Code when it starts it. Claude Desktop delivers gateway policy to its embedded Claude Code sessions this way. Machines that only run Claude Desktop do need an opt-in, which is included in this managed settings snippet:

```json
{
  "forceLoginMethod": "gateway",
  "forceLoginGatewayUrl": "https://claude-gateway.internal.example.com",
  "parentSettingsBehavior": "merge"
}
```

Without `parentSettingsBehavior: "merge"`, Claude Code can ignore parent settings when an admin source supplies the machine's managed settings. Fleets whose `policyHelper` supplies managed settings can't use this opt-in.